An Anthropic API key for a new Claude Agent SDK project comes from https://console.anthropic.com/, and the user is told how to obtain one during setup. The project itself receives a template file named `.env.example` whose content is shown below, while `.env` is listed in `.gitignore`.

```
ANTHROPIC_API_KEY=your_api_key_here
```

These three actions form the environment setup performed by the `/new-sdk-app` command in Anthropic's agent-sdk-dev plugin.